Priyanka manages a small landscaping firm, and most of its paperwork is stored in her Google account: quotes, crew schedules and supplier invoices. She already uses Claude to draft emails and wonders whether it could work with those stored documents directly instead of with text she pastes in.

The Google Drive listing in the Claude marketplace, at claude.com/marketplace/plugins/google-drive, covers that case. It connects Google Drive to Claude so that Claude can do four things: search through her documents, read file contents, upload new files and analyze her data. The listing's tagline sums this up as "Search, read, and upload files instantly."

To set it up, Priyanka opens that page and selects "Add to Claude," which opens in a new tab.